A brevity prompt for Claude Fable 5 opens with "Lead with the outcome." It asks that the first sentence after finishing answer "what happened" or "what did you find," with supporting detail and reasoning placed afterward. The prompt ranks readability above concision, so it directs the model to shorten output by choosing what to include. Compressing text into fragments, abbreviations, arrow chains, or jargon is ruled out.